**Maintenance and licensing of claude-tag-plugins**

The claude-tag-plugins repository, which holds plugins for @claude (Claude Tag), has an active maintenance status and is maintained by Anthropic. Bug reports and pull requests are welcome. The repository is licensed under Apache License 2.0. One plugin, claude-tag-data-viz, bundles four third-party JavaScript libraries under their original MIT licenses: React, ReactDOM, react-is and Recharts. The NOTICE file holds their full attribution and license text.